**Two habits that protect coordinate accuracy with Claude**

Coordinates from Claude are most accurate when the prompt spells out the format wanted, for example top-left and bottom-right corners in pixel coordinates. A second habit catches what the first misses: viewing some results by eye before committing to a high-volume run. A team extracting form fields would inspect a handful of pages with their boxes first and only then process the rest. Both precautions exist because of the limits on Claude's spatial reasoning.